Running a Claude Managed Agents session on a self-hosted environment does not change how persistent memory is attached: the memory store (public beta) still goes in the session's `resources[]` array, as it would for a cloud session. What changes is the rest of that array. Entries of type `file` or `github_repository` are not accepted there, leaving `memory_store` as the sole option. The feature is unavailable when the self-hosted environment is on Claude Platform on AWS or Claude Models on Google Cloud (Anthropic managed).